**Registering the callback for web, Desktop, mobile, and Cowork users**

A developer who wants a remote MCP server's OAuth sign-in to work from Cowork, Claude mobile, Claude Desktop, or claude.ai in a browser needs one redirect URI for all four, because these hosted Claude apps use the same fixed callback. The string to add to the authorization server, with no changes, is:

```text
https://claude.ai/api/mcp/auth_callback
```

Registering it doesn't cover Claude Code, whose loopback redirect has to be allowed separately.